**The comparison matrix in `/vendor-review`**

The `/vendor-review` skill in Anthropic's Operations plugin (anthropics/knowledge-work-plugins) tells Claude to produce a side-by-side matrix whenever vendors are being compared. The matrix covers seven dimensions: pricing, features, integrations, security, support, contract terms and references. According to the skill's tips, a request phrased like "Compare Vendor A vs Vendor B" gets this side-by-side analysis.